# Reading a thinking block's history: which compactions count

A useful habit with Claude API compaction (beta, `compact-2026-09-04`) is to ask of each thinking block, "which compactions have run since this was produced?" Only those affect it.

The question arises because models with preserved thinking apply a prefix check, comparing earlier thinking with the conversation it came from. A summary alters that conversation, and the check lets the alteration pass when the summary was written by the API. The question is relevant only if you send thinking back to such a model and keep turns after the compaction block, or after a summary or cut of your own. Those kept turns are either recent ones withheld from the compaction request or ones that arrived while a background summary was being written.

Consider a tutoring session on `claude-haiku-5-5` with two compactions, C1 and C2:

| Thinking in | Produced | Kept through | Must run on a model with preserved thinking |
|---|---|---|---|
| Turn 18 | before C1 | C1 and C2 | both |
| Turn 25 | between C1 and C2 | C2 | C2 only |
| Turn 40 | after C2 | neither | neither counts |

Turn 25's thinking was generated with C1's block in place, so it is bound to that block. It stays valid through C2 provided C2 meets the conditions, which also cover unchanged kept turns and unchanged `system` and `tools`.

C2's block covers C1's summary and each message following it in the C2 request. Whatever is left out of that request becomes the kept turns of the new block.

One way to avoid this bookkeeping is to send both compaction requests to `claude-haiku-5-5`, the conversation's own model.